To find out how many seats a Claude for Government organization has been allocated for one seat tier, an organization owner reads that tier's **Limit** on the Seats page, keeping in mind that a self-managed tier may not have one. To find out how many of the organization's users are on the tier, the owner reads **Assigned**. Users who are not active are left out of that second number, since only active users are counted in **Assigned**.